**Q: Is it true that Harvey has actual former Big Law attorneys working directly with its AI engineers?**

It is, according to Niko Grupen, Head of Applied AI at the legal AI company Harvey. In Anthropic's case study on Harvey, he said: "Our secret sauce is this environment where we have domain experts embedded into teams and processes." Harvey's legal researchers, he explained, are former Big Law attorneys who sit alongside AI researchers and engineers. The groups whiteboard together from the concept stage, "mapping legal problems to model problems." The case study says this domain expertise drives Harvey's rigorous approach to selecting models.